To launch a podcast transcript search tool, a developer creates a new workspace on Claude Platform on AWS and picks the team's existing encryption key in the same step. The key fails to attach, although it works for the team's other workspaces, which its policy names one by one.

The trouble is the order of operations. With customer-managed encryption keys (CMEK) on Claude Platform on AWS, a key policy that lists workspaces can't list one that doesn't exist yet, and during creation the new workspace does not exist. He splits the job instead: he creates the workspace without the key, then adds the workspace to the key policy. With the policy updated, he can attach the key. This cause applies to key policies that list workspaces.